Aisha's AI assistant joins other people's online workshops as a guest. It has no hosting rights, so it needs a way to ask for the live feed once it is inside and to find out when the answer is yes.

For the Zoom Windows Meeting SDK, the guide in the Zoom plugin for Claude shows how a non-host requests raw streaming permission at runtime. The app gets an `IMeetingLiveStreamController` and calls `RequestRawLiveStream()` with two wide strings, which in the guide's sample are a bot name and a description URL:

```cpp
IMeetingLiveStreamController* streamCtrl = meetingService->GetMeetingLiveStreamController();
streamCtrl->RequestRawLiveStream(L"My AI Bot", L"https://example.com/description");
```

Making the request doesn't mean that permission has been given. Aisha's app has to listen for the `onRawLiveStreamPrivilegeChanged` callback to know when it is granted. Raw streaming by a non-host needs SDK 5.12.8+.